**Which part of a long conversation triggered an async tool error?**

In a conversation with many messages and tool results, a 400 error about async tools from the Claude Messages API usually says where the problem sits. Look at the text before the colon at the start of the error message. Most of these messages begin with a dotted path to the offending block or field. If the fault lies in the third message's first block, for instance, the message begins with `messages.2.content.0`.